**Q: I'm an assistant and I manage my boss's inbox from my own Outlook. Our team also has a common support address that several of us open. Can Claude for Outlook triage those for me?**

No, neither of those is supported. Your boss's inbox is a mailbox you open as a delegate, and the team address is a shared mailbox. Claude for Outlook does not support either kind.

The add-in searches, triages, and moves mail only in your own mailbox, which must be on Exchange Online through Microsoft 365. You can still use it there to sort your own unread mail, summarize threads, and draft replies that land unsent in Outlook's compose pane.